**March 2, 2026: authorization for joining external Zoom meetings**

March 2, 2026 is the date from which an app that joins a Zoom meeting outside its own account must be authorized, according to the partner-built Zoom plugin's zoom-meeting-sdk-web skill. Which credential to supply in the Zoom Meeting SDK for Web depends on the job. Host operations use a ZAK token, which goes in the `zak` field of `ZoomMtg.join`. A bot is advised to use the `obfToken` field of that same call, which carries the App Privilege Token, abbreviated OBF.

```javascript
// Host operations
ZoomMtg.join({
  ...
  zak: 'host-zak-token'
});

// Recommended for bots
ZoomMtg.join({
  ...
  obfToken: 'your-app-privilege-token'
});
```